Nothing failed, the report was generated, and still there is no record of what was edited for `v2` of a Claude app. In the claude-api skill's eval report, that blank Harness Changes panel means the variant's directory is missing the files that describe the edit. The builder tolerates their absence quietly. To fill the panel, a non-baseline directory needs `change.md` (what changed and why), `change.patch` (a unified diff of the edited harness files) and the snapshot pairs `<name>.before.<ext>` and `<name>.<ext>`.